**Worked Example: Comparing Consumer Groups with the Morning Consult Plugin**

Suppose an analyst at a consumer goods company needs to know how two groups of consumers differ before a planning meeting. The company has added the Morning Consult plugin from the Claude Marketplace, and some of its own sales figures are already available in its AI environment.

1. **Ask directly.** The analyst types the question to Claude instead of requesting a manual data pull. The plugin's listing says it gives direct, on-demand answers without that wait.
2. **Compare and track.** The analyst asks for the two consumer groups side by side, then for the same comparison in a second market, then for the trend. Comparing markets and consumer groups and analyzing trends are all uses the listing names.
3. **Add internal data.** Because the sales figures are available in the AI environment, the analyst can layer Morning Consult insights with them, another use the listing describes.
4. **Read the basis of the answer.** The listing says every answer rests on real survey data and includes sample sizes and methodology, so the analyst looks at both before presenting a figure. In the listing's account, this helps teams decide faster and draw more value from data and research they already trust.

The plugin provides eight tools in total:

- `morningconsult_active_tenant`
- `morningconsult_data`
- `morningconsult_datasources`
- `morningconsult_list_tenants`
- `morningconsult_query`
- `morningconsult_search_metrics`
- `morningconsult_search_questions`
- `morningconsult_set_active_tenant`